The core LaunchNotes product uses Claude to power three features, according to Anthropic's LaunchNotes case study. The first is an embedded AI writing assistant that can turn any PRD (product requirements document) or tech spec into a marketing-grade announcement in seconds. The second is a direct Jira integration for automated announcement creation from any epic or set of issues. The third is Loom video transcription and announcement synthesis.